Finding out why a Managed Agents deployment is paused means reading its paused reason. That value is present whenever `status` is `paused` and is null otherwise, so an active deployment has no reason to read. A manual pause is represented by `BetaManagedAgentsManualDeploymentPausedReason`, and a pause caused by an error by `BetaManagedAgentsErrorDeploymentPausedReason`. In the Claude API's beta Deployments API, these two together make up the union type `BetaManagedAgentsDeploymentPausedReason`.